A user who withdraws a consent that was granted earlier for a specific entity produces an entry in the feed that Anthropic's Compliance API returns from `GET /v1/compliance/activities`. Code handling that entry has to allow for missing or null values: `consent_id`, `consent_type`, `entity_id` and `entity_type` are each optional and nullable. A parser written for the grant event, `user_consent_recorded`, would expect the last three to be present and would not know `consent_id` at all. The withdrawal event has the type `user_consent_revoked`.